A log-analysis agent for a hosting company reads large log dumps over many turns. Its owner reasons that deleting old dumps from the history means fewer tokens and a lower Claude API bill, and plans to have them cleared as often as possible.

The Claude API feature for this is context editing, which clears old tool uses or thinking on the server. Its purpose is to make room in the context window, and it should not be budgeted as a saving. Each clearing pass rewrites the cached conversation, which works against prompt caching. In the run Anthropic measured for the platform docs, context editing cost more than it saved.

The owner should turn it on if investigations are running out of window space, with a trigger high enough that clears are rare. For savings on sessions long enough to need it, compaction is the lever to test.